**Question:** My handler for `user_profile.program_status_updated` fetches the profile and occasionally gets a 404. Should I retry, or is the webhook sending bad IDs?

**Answer:** A 404 error on that retrieval has a specific meaning: the user profile was deleted. Handle it as a deletion.

The rest of your flow is the right one for a platform offering Enterprise Frontier Safeguards (EFS) on Claude Platform. For each event, take the ID in `data.user_profile_id`, retrieve that user profile, and act on its `programs.efs` (`Programs.Efs` in C# and Go), using the same logic as your scheduled status checks. The status on the profile can be newer than the event that prompted the retrieval, so base your action on what the profile says.